It is early January 2027, and the head of IT at a manufacturing company has decided that Claude should not look things up online for her staff, at least for now. Her Claude Enterprise organization already exists, and nobody has ever saved a choice about this.

She needs to act before January 15, 2027. Anthropic announced on December 16, 2026 that web search, which lets Claude search the web and read linked pages, would turn on that day for existing Enterprise organizations that haven't saved a setting for it. Doing nothing would therefore leave it on after the date.

To keep web search off, she opens Organization settings > Capabilities and selects "Keep disabled" before January 15. Organizations with HIPAA or CMEK, and those on K-12 programs, aren't affected by the default change.